In Anthropic's Claude for Manufacturing plugin, the `ncr-writeup` skill has a firm rule for a nonconformance report (NCR) whose requirement cannot be found. If Claude cannot locate the drawing, spec or clause, it is told to flag the NCR as blocking and say what was searched. It is never to assert a requirement. The skill describes the requirement citation as "the field the whole chain gates on" and calls blocking here "a normal, correct outcome." For detail it points to `reference/requirement-citation.md`.